**Can a retry skip ahead to launching the second client?**

It shouldn't. A second tunnel client reads the token in `data/connect-token` at startup, and recovery from a failed Docker Compose switch may have put the old connect token back in that file. For a Claude Enterprise MCP tunnel, fix the cause of the failure first. Next, make sure the file gets the new token before any second client is started. The retry does this by going back to the opening step of the switch, **Store the new token**.